**Does turning off telemetry in Claude Desktop on third-party (3P) also stop the usage numbers our organization sees? We're on the Enterprise Admin Console.**

The telemetry keys don't stop them, because those counts follow a separate switch named **Report desktop usage to this organization**. While your organization has that switch on, an app that gets its configuration from the Enterprise Admin Console sends usage analytics counts to `api.anthropic.com` every few minutes during use. This continues with all the connection-disabling keys set, including `disableEssentialTelemetry` for crash reporting and `disableNonessentialTelemetry` for product analytics.

With the switch off, expect the app to keep contacting `api.anthropic.com` at launch and at each configuration check, since it downloads its configuration from that host.